**We set up the sample workflow for the Claude Security plugin's GitHub Action, and our Dependabot PRs pass. That means they were scanned and came back clean, doesn't it?**

It doesn't. With the sample workflow for the GitHub Action of the Claude Security plugin for Claude Code, Dependabot pull requests pass with no scan, so their passing status doesn't reflect a review.

Draft pull requests from a branch of your own repository are treated the same way: they pass with no scan until they're marked ready for review. Anthropic described both behaviors when it announced pull request review in beta on Nov 24, 2026, and tied them specifically to the sample workflow.